**Where a `paths` pattern starts matching in Claude Code**

A glob like `src/**/*` needs a starting point before it can match anything. For a rule that belongs to a project, Claude Code starts from whichever directory holds that rule's `.claude` folder. For a personal, user-level rule that applies across projects, it starts from the primary working directory of the current session instead. That starting point is called the rule's base directory, and each pattern in the rule's `paths` frontmatter field is read relative to it.